**What a skill loses when a Claude Code policy keeps its hooks out**

Under a policy permitting hooks from plugins and nowhere else, some skills have their hooks kept out. Starting with Claude Code 2.1.304, such a skill loses something further when it is used in the main conversation. Both conditions matter: the hooks are excluded by that policy, and the use is in the main conversation. What the skill stops receiving in that case is its `allowed-tools`.